# Organization webhook endpoints in the Anthropic Rust SDK

The Anthropic Rust SDK groups an organization's webhook endpoints under one beta resource, `client.beta().organization().webhooks()`. Its endpoints all start with `/v1/organizations/webhooks`, and it offers six methods: `create`, `retrieve`, `update`, `list`, `delete` and `regenerate_signing_secret`. Each method takes its own params struct, and awaiting the call returns the type given below.

Two methods address the collection itself. `create(WebhookCreateParams)` sends `POST /v1/organizations/webhooks` and returns `BetaNewOrganizationWebhookEndpoint`. `list(WebhookListParams)` sends `GET` to the same path and returns `Page<BetaOrganizationWebhookEndpoint>`.

Three methods address a single endpoint at `/v1/organizations/webhooks/{webhook_endpoint_id}`. Reading it is `retrieve(WebhookRetrieveParams)`, a `GET`. Changing it is `update(WebhookUpdateParams)`, a `POST`. Both return `BetaOrganizationWebhookEndpoint`. Removing it is `delete(WebhookDeleteParams)`, a `DELETE` that returns `BetaDeletedOrganizationWebhookEndpoint`.

The sixth method is an action with a path of its own. `regenerate_signing_secret(WebhookRegenerateSigningSecretParams)` sends `POST /v1/organizations/webhooks/{webhook_endpoint_id}/regenerate_signing_secret` and returns `BetaOrganizationWebhookEndpointSigningSecret`.

Four distinct types therefore come back from this resource. The `New` variant belongs to `create` alone, so a freshly created endpoint is not the same Rust type as one that was retrieved or updated. The plain `BetaOrganizationWebhookEndpoint` is shared by `retrieve`, `update` and the items of `list`. Deletion and secret regeneration each have a dedicated type.